**Working in a Wrike workspace from Claude**

A person who wants to plan, prioritise, update and track work in a Wrike workspace directly from Claude can use a plugin made for that purpose. It appears in the Claude marketplace under the name Wrike, at the address claude.com/marketplace/plugins/wrike, and it sums up its role in one line: "Manage, update and move work forward from Claude".